**Q: I'm new to the Claude Agent SDK in Python. How do I ask my agent one thing, wait for it to finish, and then ask a follow-up that uses the first answer?**

Open a `ClaudeSDKClient` and repeat a two-step pattern. Send the prompt with `await research_agent.query(...)`, then loop over `research_agent.receive_response()`, which yields messages until the agent completes. Run the second pair inside the same `async with` block, and the follow-up remembers the results of the first.

```python
from claude_agent_sdk import ClaudeAgentOptions, ClaudeSDKClient

messages = []
async with ClaudeSDKClient(
    options=ClaudeAgentOptions(model="claude-opus-5-5", allowed_tools=["WebSearch"])
) as research_agent:
    await research_agent.query("What are the top AI startups?")
    async for msg in research_agent.receive_response():
        messages.append(msg)

    await research_agent.query("How are they funded?")
    async for msg in research_agent.receive_response():
        messages.append(msg)
```

In the second prompt, "they" makes sense because the client kept the earlier exchange.